**A short glossary for Claude Managed Agents status and data terms**

**Agent toolset.** This is the group of built-in tools, such as `bash`, `read` and `grep`, that Claude can use autonomously in Claude Managed Agents. Its status is beta on every model.

**Beta header.** A beta header opens access to an experimental Claude Platform feature or a new model capability before it becomes part of the standard API. Requests that use the agent toolset need the one named `managed-agents-2026-04-01`.

**Session.** An agent does its work, including its tool calls, within a session. Sessions are stateful resources, and that property shapes how their data is handled.

**Transcript.** The record of a session is its transcript. It persists until you delete it, so removing it is a step that the developer takes.

**Zero data retention (ZDR).** ZDR is one of two data-handling categories in which Claude Managed Agents has a stated eligibility. The status is "not eligible", and it comes with a single exception, described in the next entry.

**Legacy ZDR exception.** Self-hosted Managed Agents under Legacy ZDR is the one case that falls outside the ZDR ineligibility. Both parts of the phrase matter: the exception names a self-hosted deployment and it names Legacy ZDR.

**HIPAA eligibility.** This is the second data-handling category, and the status is again "not eligible". Do not carry the Legacy ZDR exception over to it. That exception is stated for zero data retention, whereas the HIPAA status applies to all Managed Agents sub-features.